**Q: My understanding is that fal Agent can draw on assets we've already got so that new work stays consistent. Correct?**

That is correct, going by fal's own description. fal Agent is a creative agent powered by Claude on fal's generative media platform, and one of its listed capabilities in the Claude Marketplace is "Organize and reuse assets." It lets you reference existing images, videos, and other assets from your library. The purpose fal gives for this is to maintain consistency across projects, so material kept in the library can serve as a reference point when a later project begins.